**Can I just bump my requirements file to version 1.0 of Anthropic's Python SDK and carry on, or is this one of those upgrades that needs reading first?**

It needs reading first. Anthropic describes Python SDK 1.0 as a breaking release and advises checking before you upgrade. The changes include a new minimum of Python 3.10, a move of the HTTP layer from httpx to httpx2, the removal of several long-deprecated features, and different behavior on the async client and in `AnthropicBedrock`. The place to start is the migration guide, which has before-and-after snippets for every change, so you can compare your own code with each old pattern and see what replaces it.